**Q: How does the Zoom plugin's sample code get from the webhook to an authenticated RTMS socket?**

In the Zoom plugin (Anthropic's knowledge-work-plugins repository), the example for Zoom RTMS (Realtime Media Streams) uses an `app.post('/webhook')` handler that checks for `meeting.rtms_started`. It reads `server_urls`, `stream_id` and `signature` from the payload, connects to `server_urls[0]` with the `ws` library, and responds with status 200. When the socket fires `open`, it authenticates by sending a JSON message with `type: 'auth'`, `stream_id` and `signature`.

```javascript
const WebSocket = require('ws');

app.post('/webhook', (req, res) => {
  const { event, payload } = req.body;

  if (event === 'meeting.rtms_started') {
    const { server_urls, stream_id, signature } = payload;
    connectToRTMS(server_urls[0], stream_id, signature);
  }

  res.status(200).send();
});

function connectToRTMS(url, streamId, signature) {
  const ws = new WebSocket(url);

  ws.on('open', () => {
    ws.send(JSON.stringify({
      type: 'auth',
      stream_id: streamId,
      signature: signature
    }));
  });
}
```